An engineering manager is deciding whether his team should spend time building its own logic for deciding when a request deserves a stronger model. He wants to know if another team faced the same choice and found a ready-made answer.

Sendbird engineer Clara Park, who works on Delight.ai's customer support agents, had been trying to build that very thing. When Anthropic's case study asked which recent Claude Platform capability had impressed her, she named the advisor tool, in which a cheaper model consults Opus only when it gets stuck. Her reasoning was that lighter tasks don't need Opus on every turn, while genuinely complex queries do need its reasoning power. Her team wanted a system able to tell the two apart automatically. "It solves the exact problem we were going after," she said.